**Q: Which Claude for Financial Services agents handle research and modeling?**

Three agents fall under "Research & modeling" in `anthropics/financial-services`:

- **Market Researcher** starts from a sector or theme and produces an industry overview, a competitive landscape, peer comps and an ideas shortlist.
- **Earnings Reviewer** takes an earnings call and filings, moves to a model update, and ends with a note draft.
- **Model Builder** builds DCF (discounted cash flow), LBO (leveraged buyout), 3-statement and comps models live in Excel.

The README states that agents in the repository draft work for review by a qualified professional and do not make investment recommendations.